Two teachers at different schools compare notes in mid-November 2026. One can open her apps beside a Claude chat and the other can't, so he assumes he needs a more expensive plan.

The plan is not the reason. Anthropic said on November 10, 2026 that the expanded interactive connector features, which let a supporting tool open beside the conversation or at full screen, were rolling out on all plans, on the web and in the Claude desktop app. They come as part of the new Claude experience, which brings chat and Cowork together.

That link explains the difference between the teachers. A user sees the features once their account is updated with the new Claude or their organization turns it on. The second teacher will get them when one of those two things happens for his account.